**A capability went missing, and the code didn't change**

Three hours into comparing commits, the maintainer of a recipe-planning app still can't explain why one Claude capability stopped working. Ordinary requests succeed. The only recent event is that the operations team had Anthropic start using the company's own encryption key.

That event is worth checking first. Customer-managed encryption keys (CMEK), the arrangement in which data is protected with a key from the customer's key management service, turn off some features. A feature that stops working after setup might be one of them rather than a bug in the app.

Claude Platform and Claude Enterprise each have a separate list of the features that CMEK turns off, so she should consult the list for the product her app runs on. If the feature isn't explained there and no other CMEK cause fits, she can contact her Anthropic account team.